**I assumed Claude would just paste a wall of text into the chat if I asked it to repurpose a blog post. What does it actually hand back?**

It can deliver individual files tailored to each platform, along with one artifact that shows them all. In Claude Academy's Claude.ai example, a blog post about AI-powered marketing analytics became six deliverables:

1. An 8-slide LinkedIn carousel as a PowerPoint file.
2. A Twitter thread of 10 tweets.
3. A sequence of 5 emails that moves from problem to solution to evidence to implementation.
4. Podcast talking points in the form of an interview outline.
5. An infographic outline with a detailed visual specification covering colors, typography and layout.
6. An interactive HTML showcase with tabbed navigation.